Opus, a model in the Claude 3 family, was used by many developers during the tool use beta to build sophisticated user-facing assistants. When tool use, Claude's ability to interact with external tools and APIs, became generally available on May 30, 2024, Anthropic announced that Opus would include `<thinking>` tags in its outputs. Their purpose was to clarify Claude's reasoning and simplify debugging for developers.